**`page` on List RBAC Groups**

`page` is an optional string query parameter of List RBAC Groups (`GET /v1/organizations/rbac_groups`), a Claude API endpoint for Claude Enterprise organizations only. Its value is the `next_page` token from the previous response, and sending it retrieves the next page of data. The value is a token string such as `eyJjdXJzb3IiOiAicmJhY19ncm91cF8wMSJ9`, copied from the response.

```bash
curl "https://api.anthropic.com/v1/organizations/rbac_groups?page=eyJjdXJzb3IiOiAicmJhY19ncm91cF8wMSJ9" \
    -H 'anthropic-version: 2026-10-21' \
    -H "Authorization: Bearer $ANTHROPIC_API_KEY"
```